Halfway through a large cleanup, Andre's agent stopped because he'd capped it at five turns. He would prefer not to throw away what it had worked out.

He can keep it. When a Claude Agent SDK run ends with `error_max_turns` or `error_max_budget_usd`, its session (the saved conversation history) can be resumed by ID with a higher limit. A single-shot `query()` call raises after yielding that error result, so Andre must catch the error before resuming. In Python:

```python
session_id = None
try:
    async for message in query(
        prompt="Clean up the auth module",
        options=ClaudeAgentOptions(max_turns=5),
    ):
        if isinstance(message, ResultMessage):
            session_id = message.session_id
except Exception as error:
    print(f"Session ended with an error: {error}")

if session_id is not None:
    async for message in query(
        prompt="Finish the cleanup",
        options=ClaudeAgentOptions(resume=session_id, max_turns=20),
    ):
        if isinstance(message, ResultMessage) and message.subtype == "success":
            print(message.result)
```

The `None` check matters because connection or process failures yield no result message.